`subject_prefix` on the Workload Identity Federation rule for an `ant apply` GitHub Actions job must match the `sub` claim of the job's identity token. If the job names an environment such as `agents-prod`, protected in GitHub with required reviewers and limited to main, that claim is:

```text
repo:<owner>/<repo>:environment:agents-prod
```

Enable the rule for one workspace only, the one recorded in the lockfile `claude-lock.json`, so that the token exchange doesn't need a workspace ID.